Asking Claude Fable 5 to critique its own output is one option for quality control on a multiday task, but it tends to be the weaker one. Better results tend to come from handing the check to other agents that took no part in the work and start from a clean context. For a data pipeline built over a long run, they would compare what exists with the specification. These reviewers are called verifier subagents.